**I have a stack of papers, some saved articles, and six interview transcripts for a project. Is there a Claude feature that pulls all of that together?**

Claude Cowork, which runs multi-step tasks on your behalf and is available on paid plans, fits both halves of that job. For the reading, it does research synthesis: it combines information from web searches, articles, papers, and notes into a coherent report or summary. For the interviews, it does transcript analysis, extracting themes, key points, and action items. The same analysis works on meeting notes and lecture recordings.

You could ask for the themes across your six interviews and a report that draws on the papers in one task, since grouping related work helps if you often hit usage limits.